Suppose you want issue keys such as `PROJ-1234` that show up in a Claude Code conversation to become links, and you would rather not write a script. Footer badges do that job. If you instead want a row whose content a script calculates from session data, a custom status line is the right fit. Choosing one doesn't exclude the other, because Claude Code displays the badges next to a configured status line. The badges come from the `footerLinksRegexes` key in user or managed settings.